**Keeping Claude in Slack to a Team organization's own members**

A Team plan Owner may want Claude in Slack to serve only people who hold a Claude account in their organization, not everyone in the connected workspace. The setting that does this is the Claude Tag access toggle, labeled **Restrict to your organization** for Team organizations. Slack Connect channels are a gap in its coverage, because sign-in is not always required there even after the toggle has been switched on.